Claude vision, which accepts images as model input, is a stable feature. Four platforms list it as stable with no platform-specific note attached: the Claude API, Claude Platform on AWS, Claude Models on Google Cloud (Anthropic managed) and Microsoft Foundry. The remaining platforms, Amazon Bedrock (including bedrock-runtime) and Claude Models on Google Cloud (Google managed), are stable too, but they are the ones with a stated restriction to base64 image sources.